`AssemblyAIClient` is the example C++ class in Step 6 of the Linux transcription bot guide from the Zoom plugin (anthropics/knowledge-work-plugins). It connects a Zoom meeting bot to the AssemblyAI transcription service. Its `connect()` method uses a `WebSocketClient` member named `ws` to open a WebSocket to `wss://api.assemblyai.com/v2/realtime/ws?sample_rate=32000`, and it sends the `api_key` member as the value of the `Authorization` header.

```cpp
void connect() {
    ws.connect("wss://api.assemblyai.com/v2/realtime/ws?sample_rate=32000", {
        {"Authorization": api_key}
    });
```